Asking for offline access during signing in with Claude (beta) allows an app to obtain new ID tokens, the signed tokens that hold a user's approved details, after the original login. One use is checking that the user's access hasn't ended. A sign-in made with offline access creates a sign-in connection, and either the developer or the user can end it.